Therapy that participants are allowed to receive alongside the study intervention can influence results, either by interacting with the study drug or by acting directly on the endpoints. Protocol authors are therefore asked to describe those possible effects and to explain how the independent effect of each intervention could be determined. That request appears in Section 6.5, Concomitant Therapy, of the NIH-FDA Phase 2 and 3 protocol template included in Anthropic's anthropics/healthcare GitHub repository.